**Q: My understanding is that there's no single EU-wide offer letter format and it depends on the country. Does the hiring-review skill agree?**

It does. The hiring-review skill in Anthropic's employment-legal plugin says offer letter requirements vary by EU member state, while adding that notice periods and written particulars are standard. On termination it makes one statement for the EU as a whole: there is no at-will employment, meaning no US-style right to terminate without cause or notice. According to the skill, termination in the EU requires cause and notice, and often works council consultation or collective redundancy procedures as well. For an EU hire, Claude is told to check the notice period and required particulars instead of looking for at-will wording.